**Timeline: one NCR's row in the Quality Register**

This sequence follows a nonconformance report (NCR), NCR-2026-0141, through the `ncr-writeup` skill of Claude for Manufacturing. The Quality Register is the site's list of NCRs run through the plugin.

**First write-up.** The skill directs Claude to create a row keyed `<site>_<ncr_ref>`, containing the status, containment summary, escape clock, recurrence finding and whether the previous fix held. Had no requirement been located, `status` would be `blocked`. Here one was cited, so the row reads `awaiting_approval`.

**Approval.** Before the NCR can be final, a quality owner confirms the finding, the cited requirement, the suspect scope and the containment plan. The NCR carries an `approval_state`, and until it reads `approved` the `root-cause-capa` skill blocks anything customer-facing. The row's `status` after approval is `open`.

**Root-cause work.** The `root-cause-capa` skill writes its 8D fields to the same row. These fields do not belong to `ncr-writeup`.

**Second write-up.** Someone runs `ncr-writeup` on the same NCR again. Claude is told to read the existing row first and carry forward every field the skill does not own, so the overwrite preserves the 8D fields. No duplicate appears, in line with the rule "One NCR, one row." Claude then `set`s the row, `list`s the collection, computes the register in code and publishes it.

**Close.** The user, and never the skill, decides when this happens. On "close NCR-2026-0141," Claude reads the row, sets `status: closed` with the `closed_at` and `closed_by` values the user supplied, and republishes. That action closes the NCR in the register only. Its owner closes it in the plant's quality system.